# Design note: identifiers and action paths for an organization admin dashboard (Anthropic Rust SDK)

The dashboard wraps beta methods under `client.beta().organization()` in the Anthropic Rust SDK. Each panel is organized around the path placeholder that its endpoints use.

**`directory_connector_id` panel: connector requests.** The table comes from `connector_requests().list(ConnectorRequestListParams)` (`GET /v1/organizations/connector_requests`, `Page<BetaConnectorRequest>`). A row's detail comes from `retrieve(ConnectorRequestRetrieveParams)` (`GET /v1/organizations/connector_requests/{directory_connector_id}`, `BetaConnectorRequest`). Two buttons map to `approve(ConnectorRequestApproveParams)` and `deny(ConnectorRequestDenyParams)`, which `POST` to that path with `/approve` or `/deny` appended. Since both return `BetaConnectorRequest`, the detail renderer can display their results as well.

**`connector_id` panel: roles.** A connector's role-based access control (RBAC) roles come from `connectors().rbac_roles().list(RbacRoleListParams)`, which calls `GET /v1/organizations/connectors/{connector_id}/rbac_roles` and returns `Page<BetaConnectorRbacRole>`.

**`destination_id` panel: telemetry destinations.** On the collection path `/v1/organizations/telemetry_destinations`, `telemetry_destinations().create(TelemetryDestinationCreateParams)` is a `POST` returning `BetaTelemetryDestination`, and `list(TelemetryDestinationListParams)` is a `GET` returning `Page<BetaTelemetryDestination>`. On `/v1/organizations/telemetry_destinations/{destination_id}`, `retrieve(TelemetryDestinationRetrieveParams)` (`GET`) and `update(TelemetryDestinationUpdateParams)` (`POST`) return `BetaTelemetryDestination`, while `delete(TelemetryDestinationDeleteParams)` (`DELETE`) returns `BetaDeletedTelemetryDestination`. The test button calls `test(TelemetryDestinationTestParams)`, a `POST` to `/v1/organizations/telemetry_destinations/{destination_id}/test`. Unlike approve and deny, it returns a dedicated type, `BetaTelemetryDestinationTestResponse`, and needs its own view.

**Panel without an identifier: academy enrollments.** `academy().enrollments()` has just `list(EnrollmentListParams)`, which calls `GET /v1/organizations/academy/enrollments` and returns `Page<BetaAcademyEnrollment>`. This panel is a table with no action buttons.